An operations lead notices that each colleague explains the organization's background to an AI tool separately, repeating the same groundwork. The Epilepsy Foundation planned to address this kind of duplication. David-Alexandre Jost, its Chief Technology and Innovations Officer, described the Foundation's internal rollout of Claude as a trial to see how it fits for adoption across the organization, and said the IT side already had the governance to support it. His next aim was broader AI fluency. He told Anthropic that the Foundation was planning to use the courses available for nonprofits and to teach its core and development teams to build context in Projects, share that context, and work more collaboratively rather than everyone starting from scratch. His stated goal was confidence that what staff create with AI is accurate and good enough to share with the community.